A mobile-game studio wants its coding agent to produce Excel balance sheets for designers and also follow release checklists that engineers keep alongside the code. The developer wonders how to deliver both kinds of know-how.

Claude Managed Agents calls such reusable, filesystem-based expertise skills, and skills reach an agent in two ways.

The first is attaching them through the agent's `skills` array, shown here with the Python SDK (agent creation uses the `managed-agents-2026-04-01` beta):

```python
agent = client.beta.agents.create(
    name="Release Agent",
    model="claude-opus-5-6",
    system="You help ship game releases.",
    skills=[{"type": "anthropic", "skill_id": "xlsx"}],
)
```

The second is loading them from a GitHub repository mounted on the session through the `github_repository` resource. The repository's root `.claude/skills` directory is scanned at session start, and skills in `.claude/skills/<skill-name>/` are discovered.

The studio can attach the spreadsheet skill and keep the checklists in the repository.